The Anthropic Terraform provider is a Terraform plugin, currently in beta, that manages Claude Platform resources as code. A team describes the resources it wants in HCL configuration files, and Terraform creates or updates them to match. Because the resources live in configuration, a change to them passes through the same review, plan, and apply workflow that the team already uses for the rest of its infrastructure.